**Record which account created each saved transcript**

An evaluation job loads transcripts captured from Claude Sonnet 5.6 in production and resends them under a separate, unlinked account. The requests can succeed, yet the model's earlier reasoning is missing, because the API has dropped it. Avoid this by noting the originating account alongside every stored conversation and replaying through that same account. A linked account also works. The restriction applies to Claude Sonnet 5.6's thinking blocks, which function only in the account that produced them or in one linked to it.